# Five wrong assumptions about the tool runner

The tool runner is the beta helper in Anthropic's SDKs that runs tools when Claude calls them and keeps the conversation state. Each belief below sounds reasonable and is false.

**"Every SDK includes one."** Rust is the exception. The Rust SDK has no tool runner, and Rust programs use the manual loop, handling tool calls, tool results, and the conversation themselves. Python, TypeScript, C#, Go, Java, PHP, and Ruby have a runner.

**"`ANTHROPIC_LOG` works in any language."** Only the Python, TypeScript, and Java SDKs read it. There, `info` turns on SDK logging with request and response detail, and `debug` gives more verbose output. Go, Ruby, C#, and PHP don't read the variable.

**"Configuring compaction adds its beta automatically."** For compaction at a token threshold, you add a `compact_20260112` entry to the `edits` array of `context_management`, and you also create the runner with the `compact-2026-01-12` beta yourself. The automatic part comes later: the API summarizes the conversation at a threshold you can set, and the runner returns the summary on subsequent requests, letting the task run past the context window.

**"Any request field is editable between turns."** The runner defaults to a message thread wherever threads are available, and a thread locks the system prompt, the tools, and the fixed parameters. A runner created without a thread is free of that lock. On models with preserved thinking, though, changing the system prompt, the tools, or an earlier message can still lead to a 400 error.

**"In Ruby, assigning to `runner.params[:messages]` always takes over the history."** The location decides. The reassignment takes over message history inside an `each_message` or `each_streaming` block and nowhere else.